# How to set up the Compliance API for a Claude Platform organization

The Compliance API, which Anthropic announced for the Claude Platform on March 30, 2026, lets admins retrieve audit logs programmatically through an activity feed, a log of security-relevant events across the organization. These are the setup steps Anthropic gave with the announcement.

1. **Contact your Anthropic account team.** The account team is the route for getting the Compliance API enabled for your organization.
2. **Create an admin API key.** This step comes after the API has been enabled.
3. **Query the activity feed endpoint.** Use the admin API key from the previous step to make the request.

**A warning about timing.** Logging begins once the API is enabled. Historical activities from before that point aren't available, so the first query cannot return events that happened earlier than enablement.

**For Claude Enterprise customers.** An organization that already uses the Compliance API for Claude Enterprise has an additional option. It can add its Claude API organization to the same parent organization, and then filter activity across both from a single feed. This option depends on the Compliance API already being in use for Claude Enterprise.

**Where to read more.** The documentation for the Compliance API is on the Anthropic Trust Center.